Where an item lands in an Enterprise Search digest depends on what kind of event it is. An approval, a rejection, a policy or direction change, or a conclusion reached in a thread or email is a Decision. A reference to the user, or a discussion of their projects or areas, is a Mention. A status change on a followed project, a document update in the user's domain, or a finished item the user was waiting on is an Update. These definitions come from the digest skill in Anthropic's Enterprise Search plugin.